To test her monitor for Anthropic's access records, a developer at a subtitle-generation tool lists tampering scenarios: an event deleted, an event reworded, a whole different history served, and a backdated event slipped in. She wants to know which ones get caught.

The Access Transparency transparency log on Claude Platform (beta, read through the Compliance API) addresses all four, provided she holds a checkpoint, the signed statement committing to the entries so far. Verification against that checkpoint fails if a committed event is later deleted or rewritten in the log. It also fails if she is served a history different from the one served before. New entries can only be appended, so nothing can be inserted into history she has already verified.

For an individual event she holds, the log proves that its leaf fields, the fields serialized into its log entry, match what Anthropic committed byte for byte.